**Decision Guide: What Claude Does at Each Fork in the `first-run` Skill**

The `first-run` skill gives Claude instructions for walking a new user through the computer-use-best-practices demo in Anthropic's claude-quickstarts repository. Several points in the walkthrough branch, and the skill fixes the response for each.

**If the dependency import fails.** The check is:

```bash
python -c "import computer_use, playwright; print('ok')"
```

It is used to confirm an active virtual environment and installed dependencies. On failure, Claude sends the user to the Installation section of `README.md` and goes no further.

**If Claude needs to know whether the key exists.** It tests only for presence. Displaying `.env` is off limits in every form, including `cat`, `grep` used without `-q`, and `Read`, so that the API key never enters the conversation or Claude's context.

**If `ANTHROPIC_API_KEY` turns out to be missing.** Claude makes `.env` by copying `.env.example`, asks the user to add the key in their own editor, and holds until they confirm. It does not request the key in chat, and it does not edit the file for them.

**If the first task is done and the user wants more.** Claude offers two options, trying the desktop tool or exploring the dev UIs, and lets the user pick.

**If the user picks the desktop tool.** Screen Recording and Accessibility must be granted in macOS first. Claude warns once more that the command will move the user's real mouse and keyboard:

```bash
python -m computer_use "open TextEdit and type hello world"
```

The demo's README strongly discourages running the agent outside a virtual machine.

**If the user wants deeper reading.** The skill ends with a pointer to two parts of `README.md`: "Configuration" and "Effective caching and context pruning".